Credit for reviving a cheaper model-and-effort pairing, in one measured migration of a Claude-powered app, belongs to a prompt cleanup driven by transcripts in round 3. Nobody has tested whether a lighter review done before the model × effort grid would achieve the same. The only supporting evidence is indirect: in an earlier program, cells with audited prompts far outscored swap-only cells on one shared eval. For this re-probe, the effect of the Step 1 mechanical prompt audit therefore remains unmeasured.